The maintenance calendar at a ski-resort lift-pass company is planned a few weeks out, and its platform engineer dislikes surprises. She wants to know how much warning comes before the key that signs her access records changes, and how much re-checking follows.

For the Access Transparency transparency log on Claude Platform (beta), Anthropic announces a planned key rotation at least 30 days ahead in the published key fingerprints. That listing gives the switch date, what changes on it, and when to upgrade `axt-verify`, the open-source verifier.

The follow-up work is small. A checkpoint, the log's signed statement of its contents, commits to the entire history. She verifies one checkpoint signed by the new key, plus a consistency proof (evidence that the log only grew) leading to it from her saved checkpoint. Those two checks together cover every earlier entry.